Task 5, Report Assembly, is the last step of the initiating-coverage skill in Anthropic's financial-services repository and produces the final DOCX report. It embeds every chart that Task 4 (Chart Generation) created, whether that is the minimum of 25 or as many as 35. The skill gives visual density as the reason and sets the rate at one chart per 200-300 words of the report.